**SSL certificate and proxy errors during a Claude Code session**

When a Claude Code session hit an SSL certificate problem or could not connect through a proxy, release 2.1.273 of September 15, 2026 made the message more useful by stating the error code along with the thing to fix. For a corporate certificate authority (CA) that was not trusted, for instance, the error pointed the user to `NODE_EXTRA_CA_CERTS`.